**My DELETE on a Claude Tag channel fails with `slack_channel_enabled`. What's the correct order?**

Turn Claude off first, then remove the channel. The Claude Tag API (beta, Claude Enterprise) returns `slack_channel_enabled` when `enabled` still has to be set to `false`. Send `{"settings": {"enabled": false}}` with `POST /slack_channels/{id}`, and then run:

```bash
curl -X DELETE \
  "https://api.anthropic.com/v1/organizations/claude_tag/slack_channels/$CHANNEL_ID" \
  -H "x-api-key: $ANTHROPIC_API_KEY" \
  -H "anthropic-version: 2026-10-21" \
  -H "anthropic-beta: experimental-claude-tag-2026-10-21"
```

`CHANNEL_ID` holds the channel's `slch_` ID. Removal can't be undone: it deletes the channel's settings, bundle attachments, sessions, transcripts, memory, routines and artifacts in Claude Tag, although the Slack channel doesn't change. If you only wanted Claude out of the channel, stop after the first step, because a removed channel returns to workspace settings that can turn Claude on again.